The operations manager of a catering business has an agent that reasons well but does not know how her company actually plans an event. Anthropic described running into this same gap while building and deploying its own agents: agents have intelligence and capabilities, but not always the expertise to tackle real work effectively. In its January 22, 2026 article on the subject, Anthropic said this gap led it to create Agent Skills.

Skills are organized collections of files that package domain expertise, meaning workflows, best practices, and scripts, in a format agents can access and apply. The manager could write down her planning workflow and best practices as such a collection. In Anthropic's words, skills "turn a capable generalist into a knowledgeable specialist."